Suppose a product has several features that call Claude, and an engineer wants to know which one sent a particular slow request. Seeing that request inside the application's own traces, linked to the originating feature or user, answers the question. The same data supports tracking latency and token spend, investigating failures, and turning real traffic into evals. All of this comes from OpenTelemetry tracing, which the Claude API and the Anthropic SDK provide.